**My understanding is that Claude Desktop 3P checks with me before it edits a SharePoint list or publishes a page through the Microsoft 365 connector. Correct?**

That's correct as the default behavior. In Claude Desktop on third-party (3P), the version that sends model inference through a provider your organization configures, users of the built-in Microsoft 365 connector are by default asked to confirm before a SharePoint list or page is changed or published. The confirmation covers both kinds of action, changing and publishing, and both kinds of item, lists and pages. The Claude changelog described this default on Dec 10, 2026, when it announced that the connector works with SharePoint lists and HTML pages as its permission settings allow.